Opening pull requests, posting comments and reading CI results remain possible in a Claude Code self-hosted environment (public beta, Team and Enterprise plans) even when the runner image ships no GitHub CLI. The conditions are that the runner uses Anthropic-managed git and that the image has Claude Code v2.1.287 or newer. Everything goes through GitHub's REST API by way of `gh api`, the sole command of the built-in `gh` that Claude Code can supply in this case.